Usage and Cost Analytics API reports gained a tag dimension on December 16, 2026, in beta and only for eligible Claude Enterprise organizations. The API could break down usage and cost by a tag, with a cost code as one example. The breakdown spanned projects and also the chats and sessions that sit outside projects.